Outtake, the AI cybersecurity platform founded in 2023, had three growth figures listed in Anthropic's profile of July 22, 2026. Its annual recurring revenue grew 6x year-over-year. Its customer base grew faster than that, by more than 10x year-over-year. The profile also reported the volume of the company's work: Outtake scanned 20M+ potential cyberattacks in 2025 alone.